Handling refusals on an Anthropic Ruby SDK client that resumes turns automatically is done with a request param, `fallbacks`, in the places where it is available. One limit applies: after a turn has resumed, no fallback is attempted. The middleware route is closed, because `BetaRefusalFallbackMiddleware` can't be used together with the beta middleware that does the resuming, `BetaAutoResumeMiddleware`.